A codebase with a workflow based on pull requests (PRs) points the claude-automation-recommender skill to an official Claude Code plugin with specialized review agents covering code, tests and types, and that plugin is pr-review-toolkit. Automated multi-agent review with confidence scoring is the feature of a different official plugin, code-review. Both appear under Development & Code Quality in the skill's plugins reference.